**An old string in the environment file**

A board-game café's rules helper lets Claude look up games on a remote server. Its environment file holds the version string `mcp-client-2025-04-04`, and the developer hopes that some cloud still lists it so that no rewrite is needed.

None does. That header belongs to the deprecated version of the MCP connector, the beta Messages API feature for remote Model Context Protocol servers, and it is absent from the required beta headers on every platform.

Two headers are listed everywhere the connector is supported: `mcp-client-2026-11-21` and `mcp-client-2025-11-20`. That covers the Claude API, Claude Platform on AWS, Claude Models on Google Cloud (Anthropic managed) and Microsoft Foundry. The migration target for the old header is `mcp-client-2025-11-20`, and the body changes too: tool settings move from `tool_configuration` to an `mcp_toolset` object in `tools`.